Claude Code agents do not self-schedule, according to a skill in Anthropic's employment-legal plugin, so automating a recurring check of employee leave deadlines takes a separate integration such as a calendar reminder or a cron job. The same guidance advises running the check once a week, prompted by a reminder set for Monday morning. The command that reminder should call up is `/employment-legal:leave-tracker`, which starts the `leave-tracker` skill.